Creating the staff organization first and accepting the Enterprise Frontier Safeguards (EFS, beta) terms second means the retention arrangement covering your whole customer-traffic organization won't be copied. Reverse the order: terms, then creation. Hold off on sending Claude requests from the new internal organization until the copy is on, because earlier requests are retained, though this has no effect on your other organizations. The arrangement being copied is Legacy zero data retention (Legacy ZDR).